An analyst comparing AI coding vendors for an investment memo needs one line explaining what each company has chosen to concentrate on. For the maker of Devin, the AI software engineer, she wants the company's own answer.

Cognition's CEO, Scott Wu, gave it in a Q&A with Anthropic. After saying that no single product covers all of software engineering and that Cognition picks one thing to do best, he named it: "For us, that is largely the entire flow of how you work with and use a full remote agent."

Devin is that kind of agent: in Wu's account, success means a well-scoped ticket comes in, the agent ships it, and the pull request gets merged. The analyst's line can therefore say that, according to Wu, Cognition's focus is largely the whole experience of working with and using a remote agent.